**My trace shows the Sessions API call but none of the Managed Agents turns. Did I misconfigure the tracer provider?**

*I registered an OpenTelemetry tracer provider with the Anthropic SDK and haven't touched anything else.*

Missing turns are expected with that setup, since you have SDK tracing only. It records Sessions API requests but not Managed Agents turns. Four items come only from API tracing on Claude Platform: each model run within a request, Managed Agents turns, server tools that the API runs, and MCP connector tools that the API runs. To capture them, have someone with the Admin permission add a destination in the Claude Console or with the Admin API. API tracing is supported on the Claude API, Claude Platform on AWS, and Claude Models on Google Cloud (Anthropic managed).